**Admin role and accepted terms, checked before escalating**

Before contacting your Anthropic account team about a Claude Console control that won't show up, look at your own role and at your organization's paperwork. Are you an Organization Admin? Did the organization accept the terms for Enterprise Frontier Safeguards (EFS)? A "no" to either is the thing to address. Two "yes" answers mean the account team should take over. This sequence applies to the control labeled **EFS eligible**.